`CLAUDE_CODE_CUSTOM_HEADERS_HELPER_TTL_MS` is the Claude Code environment variable that controls how often headers supplied by `customHeadersHelper` are refreshed. Its value is an interval in milliseconds, and its default is `300000`, which equals five minutes. Claude Code v2.1.341 or later is required. The example below shortens the interval to one minute for the current terminal session.

```bash
export CLAUDE_CODE_CUSTOM_HEADERS_HELPER_TTL_MS="60000"
claude
```